**Giving Claude Code a new capability**

To extend what Claude can do in Claude Code, write the instructions down in a `SKILL.md` file. From then on they are part of Claude's toolkit, and Claude draws on them when they are relevant. If you want to trigger them yourself, type `/skill-name`, substituting the real name. This kind of instruction file, usable both at Claude's discretion and on your direct command, is called a skill.